**Help > Troubleshooting > Show Logs in File Explorer** is the Claude Desktop menu item on Windows that saves a copy of the app's log folder to Downloads. It is the place to start when a device keeps refusing Claude Code sessions in WSL. Open `main.log` in the saved copy and search for the line below; the reason for the denial comes after it in parentheses, for example `(cli-file-present)`.

```text
[wslPolicyGate] denying WSL session
```